An agency analyst named Dara keeps a homemade spreadsheet template for lining up Google and Meta results. Filling it in gives her numbers side by side, but she still has to write the story and decide what to recommend first.

The /performance-report skill in the Marketing plugin for Claude Cowork does both parts. It builds a marketing performance report with key metrics, trend analysis, wins and misses, and prioritized recommendations. This skill and the plugin's other performance-reporting skills are already structured to compare spend, reach, and conversion across platforms and to write the readout.

Dara adds the Marketing plugin, points Cowork at the folder holding her exports, and runs /performance-report. If her admin manages plugins and Marketing isn't available yet, she can ask Cowork for the analysis and recap deck in a plain prompt instead.